**A tampering alarm that a missed upgrade can trigger**

An inclusion proof that fails to lead to the signed root hash normally points to an altered record. In the Access Transparency transparency log, which is in beta, the same symptom has an innocent cause: the verifier is too old for the leaf version (the marker of which fields a log entry commits to) used by the affected events. All events with that version then fail together. The tool is Anthropic's `axt-verify`, the result is exit status `1`, and the errors go away under a release able to rebuild that version.